**Q: Will candidate emails go out without me seeing them first?**

They are not supposed to. The hiring-screener skill in Anthropic's small-business plugin tells Claude not to send candidate replies without the owner's approval, because a rejection sent to someone meant to get an interview cannot be recalled. Claude is to present the batch grouped by type: interview invites, holds, declines, and question emails for "cannot-assess" candidates, those missing a needed fact. The skill's example opens with "Ready to send, pending your yes:", lists 3 interview invites, 2 holds, 31 declines and 4 question emails with names, and ends with "Want to read any before I send?" Grouping makes approving forty messages one decision, but that decision still belongs to the owner.